It is the day before payday at a staffing agency, and Rosa, the payroll clerk, has many line items to correct, several to remove, a run to sign off and one payment that should not go out. She wonders whether the connection between Claude and her payroll platform has actions named for such jobs.

Her platform is Check, and the Check server's listing in the Claude marketplace includes five payroll and payment tools:

```
approve_payroll
approve_external_payroll
bulk_update_payroll_items
bulk_delete_payroll_items
cancel_payment
```

Going by their names, the two bulk tools match her corrections and removals, the two approval tools concern sign-off, and `cancel_payment` matches the unwanted payment. The listing names running and approving payrolls among the server's uses. It also mentions a separate sandbox endpoint for safe testing, where Rosa could try the server first.